Writing the final letter of objections to a subpoena remains a job for the user together with outside counsel when they work with Anthropic's claude-for-legal repository. What they receive as groundwork is an objections framework, meaning a structured list of possible objections such as relevance, burden and privilege. That framework comes from the subpoena-triage skill of the litigation-legal plugin, which stops short of the letter and notes, as a future item, "a dedicated objections-draft skill".